**Instructions that Claude loads when a task needs them**

Claude can read your written steps, format, or checklist at the point when a request requires them. Those instructions may stand alone, or they may come with scripts and reference files, both of which are optional. Written instructions of this kind, loaded by Claude when the task at hand calls for them, are called a skill.